Lighter-touch is one of the three supervision styles a professor may pick in the cold-start interview of Anthropic's legal-clinic plugin. Outputs under this style still carry the standard AI-assisted label and verification prompts, but the plugin adds no further review gates, no queue and no extra flags. Supervision happens through the structure the clinic already has, such as case rounds and one-on-ones, and not through the plugin.